`ant beta:environments list` prints the name and ID of each environment on a self-hosted Claude Managed Agents server:

```bash
ant beta:environments list
```

A session requires one such environment ID (`env_...`) along with an agent ID (`agent_...`). With the quickstart stack, look for the environment named `compose-sandbox`. With the Helm charts, look for `default`. If you run your own workers, the processes that execute built-in tools, use the environment ID that the admin CLI printed when you set them up.